A 404 in response to setting a Slack channel up for Claude Tag can mean the channel did not pass a check with Slack. An archived channel fails it, and so does a channel outside the workspace or one that Claude's Slack app cannot see. The app performs this confirmation before the setup takes place. It is part of the Claude API's beta Set Up Slack Channel endpoint, called as POST `/v1/organizations/claude_tag/slack_channels`.